A graduate student rewrote a thesis chapter late at night and now thinks last week's draft was better. The chapter is stored in Folder, and he wants to see what earlier drafts exist and return to one. He also has a paper on his laptop that belongs with his other files.

Both needs fall under `folder-files`, one of the skills in the Folder plugin listed in the Claude Marketplace. The skill covers finding, reading, saving and editing files in Folder. It also covers bringing in a file from a link or from the computer, seeing a file's history, and putting a version back.

It is meant for when a person asks about one of their files or asks to save one. The student would ask Claude for the chapter's history, name the version to put back, and ask to bring in the paper from his computer.